**Q: Valibot + Claude tools in TypeScript. How?**

Use `betaStandardSchemaTool`, the Anthropic TypeScript SDK's beta helper for schema libraries that implement Standard Schema, which Valibot does. Import Valibot as `v`, import `toStandardJsonSchema` from `@valibot/to-json-schema`, and wrap the Valibot schema in that function before assigning it to `inputSchema`. The tool also takes a `name`, a `description` and a `run` function.

```ts
import { betaStandardSchemaTool } from '@anthropic-ai/sdk/helpers/beta/standard-schema';
import * as v from 'valibot';
import { toStandardJsonSchema } from '@valibot/to-json-schema';

const weatherTool = betaStandardSchemaTool({
  name: 'get_weather',
  inputSchema: toStandardJsonSchema(
    v.object({
      location: v.pipe(v.string(), v.description('The city and state, e.g. San Francisco, CA')),
      unit: v.optional(v.picklist(['celsius', 'fahrenheit']), 'fahrenheit'),
    }),
  ),
  description: 'Get the current weather in a given location',
  run: async (input) => {
    return `The weather in ${input.location} is ${input.unit === 'celsius' ? '22°C' : '72°F'}`;
  },
});
```

A schema that doesn't implement `~standard.jsonSchema` needs the helper's `jsonSchema` option.